**Q: Am I right that the "Bolta for Social Media checks" plugin is a replacement for bolta, so I'd install it on its own?**

No, that isn't what the listing says. The page for "Bolta for Social Media checks" in the Claude plugin marketplace on claude.com gives the instruction "Install next to bolta." The plugin is meant to sit alongside bolta, not to take its place. Its listing presents it as a set of checks: Claude shows what will happen and waits for your yes before anything public, approved, turned down or final in Bolta. Following the listing means having both installed, bolta and the checks plugin beside it.